**I figured Anthropic uses one all-purpose role to save and fetch retained data in our EFS bucket. Wrong?**

Writing and reading have separate roles in the Enterprise Frontier Safeguards (EFS) CloudFormation template for a customer-held S3 bucket.

The ingest role, `anthropic-efs-${RoleDigest}-ingest`, is assumed with source identity `anthropic-efs-ingest`. It has `s3:PutObject`, `s3:AbortMultipartUpload` and `s3:ListMultipartUploadParts` under `slab/` and `media/`, and no `s3:GetObject`.

The read role, `anthropic-efs-${RoleDigest}-read`, is assumed with source identity `anthropic-efs-read`. It can get objects and object versions, and list both, under `slab/`, `media/` and `slab-manifest/`. It has no write grant.

Every one of these grants also reaches the same folders under `safeguards-data/`, for example `safeguards-data/media/`. RoleDigest stands for the 20 characters that make the role names unique to your stack.